**My custom skill exists in the Claude Skills API. How does a Managed Agents agent get it, and must I state a version? I'm on the Python SDK.**

Attach it to the agent definition in `agents.create()`, passing the ID from the Skills API as `skill_id` and `"custom"` as `type`:

```python
agent = client.beta.agents.create(
    name="Financial Agent",
    model="claude-opus-5-6",
    system="You are a financial analysis agent.",
    skills=[
        {"type": "custom", "skill_id": "skill_abc123", "version": "latest"},
    ]
)
```

Here `"skill_abc123"` stands for your skill's ID. Stating a version isn't required: `version` is optional and defaults to `"latest"`, and it also accepts a specific version number. That optional field applies to Anthropic skills too, whose `skill_id` is a name such as `"xlsx"`.